**I've got two jobs: a wall dashboard of our Security posture status, and a history of who accepted which risks. Same data source for both?**

Use a different one for each. Once the Compliance API is enabled, it offers two views of Security posture in claude.ai.

The Activity Feed carries the changes that the page records. It answers your history question of who accepted which risk, when, and until when. It also suits ingestion into a security information and event management (SIEM) system and alerts on risky changes.

An endpoint returns current results, which is what the dashboard needs. It also serves for seeing risks in effect and verifying events you stored. The endpoint returns no history, and its response leaves out some controls and some attestations.